A telemetry destination, a resource in the Claude API's beta organization endpoints, describes where and how OpenTelemetry spans are exported. It has four parts: an OTLP/HTTP endpoint, the request headers that accompany every delivery to that endpoint, a setting for what the exported spans contain, and the set of workspaces it covers. Each destination belongs to an organization. Spans from a workspace are delivered to every enabled destination that covers the workspace.